**Q: We run Claude Managed Agents sandboxes on GKE and want the switch to the `v1beta1` Agent Sandbox API to happen on our schedule. When does it switch, and can we hold it back?**

By default the `cma-sandboxes` chart takes `v1beta1` at any `helm install` or `helm upgrade` on a cluster that serves it, and the dispatcher (the `cma-dispatcher` deployment) takes it when it starts.

To pick the moment yourself, add this to the settings file and run `helm upgrade` before the cluster serves both versions, which begins at GKE 1.36.3-gke.1767000:

```yaml
gke:
  sandboxAPIVersion: v1alpha1
```

Remove `gke.sandboxAPIVersion` in the first migration step, where you delete the warm pool, upgrade the release and restart the dispatcher. The move must still happen before GKE 1.37.2-gke.1325000 removes `v1alpha1`.